**Where the embeddings live in the Bedrock course's RAG example**

A Retrieval-Augmented Generation (RAG) pipeline needs a place to keep embeddings (text converted to numerical vectors) and a way to find the stored ones most similar to a query. Claude Academy's "Claude with Amazon Bedrock" course meets both needs with a vector database that it builds from scratch in Python. Vectors go in through `add_vector`, and similar ones come back through `search`. Both methods belong to the course's custom class, `VectorIndex`.

```python
store = VectorIndex()
store.add_vector(embedding, {"content": chunk})
store.search(user_embedding, 2)
```